**My sessions have no budget at all. Do I still get a spend report when a turn finishes, or is that only for capped sessions?**

You still get one. A Claude Managed Agents (beta) session emits a `session.usage` event immediately before it goes idle, whatever the stop reason. `budget_reached` is only one of those reasons.

The event is a cumulative snapshot, and it appears in both the events list and the session stream. It carries token totals, `list_cost` (spend at public list rates), `active_seconds`, and the `server_tool_use` request counts, named `serverToolUse` in Java and PHP and `ServerToolUse` in C# and Go. The `budget` is included only if the session has one. Because the totals are cumulative, take the latest event rather than adding snapshots together.